A Python developer maintains a study-group bot for organic chemistry students, whose threads run all semester. She wants one complete, working call that has Claude Opus 5.6 condense older discussion automatically.

Threshold compaction does this: once input reaches a token threshold (150,000 by default), the Messages API summarizes older context mid-request. The feature is in beta, so the Python SDK call goes through the `client.beta.messages` namespace and lists the beta in `betas`:

```python
client = anthropic.Anthropic()
messages = [{"role": "user", "content": "Quiz me on reaction mechanisms"}]

response = client.beta.messages.create(
    betas=["compact-2026-01-12"],
    model="claude-opus-5-6",
    max_tokens=16000,
    messages=messages,
    context_management={"edits": [{"type": "compact_20260112"}]},
)
```

The `max_tokens` value also caps the summary. Claude Opus 5.6 writes long summaries, so 16,000 is the minimum to use on that model.